**What `take_finished` lacks for progress updates**

In the sample Python async tool loop for the Claude Messages API, `take_finished` does the waiting and gathers tool results. It deals only with calls that finish. A progress update is a further result for a call that is still running, carrying new output, so the unmodified function never produces one. Extend `take_finished` to handle and collect new output from running calls as well. A second edit is required in `add_results`, the function that places results in `messages`.